# How to create a Workspace with the Claude API

Creating a Workspace for your organization takes one request to the Claude API's Create Workspace endpoint, `POST /v1/organizations/workspaces`.

**1. Send the request.**

```bash
curl https://api.anthropic.com/v1/organizations/workspaces \
    -H 'Content-Type: application/json' \
    -H 'anthropic-version: 2026-10-21' \
    -H "Authorization: Bearer $ANTHROPIC_API_KEY" \
    -d '{
          "name": "Workspace Name",
          "display_color": "#6C5BB9",
          "external_key_id": "ekey_01SDCCSbTxrXDpWc1phhtcfK",
          "tags": {
            "env": "prod",
            "team": "platform"
          },
          "user_profile_id": "uprof_01SDCCSbTxrXDpWc1phhtcfK"
        }'
```

Be deliberate about `external_key_id`. It names a customer-managed encryption key (CMEK) configuration, it works only if CMEK is enabled for your organization, and an attached key can never be detached or replaced.

**2. Read the result.** Success is HTTP 200, and the body is a `BetaWorkspace` object whose `type` is `"workspace"`. Save its `id`, which looks like `wrkspc_01AbCdEfGhJkLmNpQrStUvWx`. Alongside it come `name`, `created_at`, `archived_at`, `compartment_id`, `data_residency`, `display_color`, `external_key_id`, `tags` and `user_profile_id`.

**3. If the call fails, find the code.** The endpoint's own error codes are delivered in the response body at `error.details.error_code`. As with every method in the API, the general HTTP errors can come back too.

**4. Match the code to its status.** Nearly all Create Workspace codes arrive with HTTP 400. Four do not:

| Code | HTTP status |
|---|---|
| `sandbox_egress_restricted` | 403 |
| `external_key_changed` | 409 |
| `authorization_check_unavailable` | 503 |
| `workspace_created_incomplete` | 503 |

Because so many codes share 400 and two share 503, the status alone usually doesn't identify the failure.